**`pause_turn` and the container ID**

`pause_turn` signals that the Claude API paused a long-running turn, and it can appear as the stop reason on responses that use the code execution tool. Claude continues once the response is passed back as-is in a subsequent request. That follow-up must also send the paused response's container ID in the top-level `container` parameter. Leaving the ID out starts the request in a new container, and files created earlier in the turn are lost.